**DeleteVault and ArchiveVault in Claude Managed Agents**

DeleteVault and ArchiveVault are two separate operations in Claude Managed Agents (beta). Both act on a vault, the store of credentials that Anthropic manages on a developer's behalf. DeleteVault deletes the vault, while ArchiveVault archives it. They differ in HTTP method and in path:

```
DELETE /v1/vaults/{vault_id}           DeleteVault
POST   /v1/vaults/{vault_id}/archive   ArchiveVault
```

The Python and TypeScript SDKs offer them as `client.beta.vaults.delete` and `client.beta.vaults.archive`.